**Should a scheduled verification job be cancelled after unenrolling?**

Leave it running. Past events stay readable and provable at the same Compliance API endpoints after an organization stops using Access Transparency, because Anthropic deletes no part of the record. A later return to the feature picks up the same record, and a proof that it only grew can span the inactive stretch. That record is the Access Transparency transparency log, currently in beta.